**Q: Claude Code started this morning with a line about "starting with defaults". What happened, and what do I have to redo?**

If the line looked like this, the file it names was blank and none of its `.backup` copies holds anything:

```text
Claude configuration file at /home/user/.claude.json was empty and no backup holds anything: starting with defaults.
```

Claude Code (v2.1.318 or later) therefore started with defaults for what that file holds. Set up again whatever you had configured there. For example, add your `user` and `local` scope MCP servers with `claude mcp add` from your terminal, and sign in again if Claude Code asks. Your `settings.json` files and `.mcp.json` are separate files.